Prospects write to competitors in the same sitting, so a long reply works against the business, and a proposed time that is already booked forces another round of messages just when speed counted. For those two reasons each reply to an inbound lead stays below 100 words and offers only times actually read from the calendar. Both requirements come from the rules that apply across every reply in speed-to-lead, a skill in Anthropic's Small Business plugin.